**Q: I'm scripting our Claude Tag setup. How do I change which GitHub repos a Bundle lets Claude touch?**

Call Update Bundle Repositories in the Claude API (beta): `POST /v1/organizations/claude_tag/bundles/{bundle_id}/repositories`. It replaces the GitHub repositories that a Claude Tag Bundle grants Claude access to, covering both write access and read-only access. Fill `bundle_id` with the Bundle's identifier, which always begins with `capp_`, as in `capp_011CZkZjLP1cWxj5EtMmdgbq`.

The lists you send are replacements, so each one must contain every repository you want in it afterward. Bundles managed in claude.ai can't be changed through this endpoint; the request returns 400.